An online course creator hired a developer to send students a follow-up message after each Zoom session. Some students got the message twice, and the developer assumed each notification would come exactly one time.

The Zoom plugin's webhooks runbook, in Anthropic's knowledge-work-plugins repository, says to treat webhook delivery as at-least-once, so the same event may arrive more than once. Its retry and idempotency guardrail has two further rules. Deduplicate by event ID, timestamp or resource key before side effects, and keep handlers safe to re-run.

Sending a message to a student is a side effect, so the duplicate check has to come before it. The developer should identify each event by its ID, timestamp or resource key, skip any event already handled, and send the message only after that check passes.